Two developers on a public library's reading-recommendation bot disagree. One tags specific pieces of the prompt for reuse, the other prefers a single switch for the whole request, and both believe the team has to pick one.

The Claude API offers both ways of placing prompt cache breakpoints, and they combine in one request. Explicit `cache_control` markers go on individual content blocks. Automatic caching is one `cache_control` field at the top level of the request, on models and platforms that support it.

```json
{
  "cache_control": {"type": "ephemeral"},
  "system": [
    {"type": "text", "text": "<collection overview>", "cache_control": {"type": "ephemeral"}}
  ]
}
```

Combining them returns a 400 in two documented cases. The first is when explicit markers already occupy all 4 breakpoint slots. The second is when the last block has an explicit marker whose TTL differs from the top-level field's TTL. The request above uses two slots and has no such conflict.